**Q: In law school I learned that sharing with a third party waives privilege. Wouldn't sending material to Claude count?**

In Anthropic's view, stated as of June 2026 and not as legal advice, disclosure to a non-adversary vendor that is bound to confidentiality waives neither of the two relevant protections. Attorney-client privilege shields confidential lawyer-client communications on legal advice. The work-product doctrine shields material that a lawyer prepares in anticipation of litigation.

Lawyers already depend on this footing when they use e-discovery platforms, document-review vendors, court reporters, and translators. Anthropic notes that courts ruling after *United States v. Heppner* applied it to AI as well, though none of those were appellate decisions and other jurisdictions may disagree. Your own counsel should judge whether your Claude configuration fits.